Yoodli is a secure, experiential learning platform made by a North American software startup that builds on the Claude Platform. It uses AI sales roleplays so that enterprise teams can practice high-stakes conversations before they happen. Sales reps use it to rehearse discovery calls, customer success teams to prepare for escalations, and leaders to practice difficult feedback conversations. In each case the other party is an AI persona that listens, pushes back and stays in character.